To work out which `using` directive a Managed Agents type needs in C#, start from the resource that the type belongs to. Take the resource's name from its `client.Beta` member and append it to `Anthropic.Models.Beta`. Code that calls `client.Beta.Sessions` therefore imports `Anthropic.Models.Beta.Sessions`, and code for agents or environments imports `Anthropic.Models.Beta.Agents` or `Anthropic.Models.Beta.Environments`. Vault types are found the same way in the Anthropic SDK, under `Anthropic.Models.Beta.Vaults`.